**My prep docs sometimes end up on a shared screen. Will the /pre-meeting skill have Claude writing things like "I noticed your allocation drifted"?**

It is told not to. The /pre-meeting skill in Anthropic's Claude for Financial Advisors plugin has Claude write the client review prep doc in the advisor's voice or in no one's, and Claude never appears in it as "I", "me" or "my". The rule covers the whole file, talking points included, and applies even when the doc never reaches the client. The reasons given are that other people may read the file without the conversation around it and that you may screen-share parts. For the same reason, the language stays client-friendly throughout. The closing chat message is not part of the document, so the rule doesn't cover it.